**Letting a Claude Science analysis run without step-by-step questions**

When you want Claude to carry on through an analysis instead of pausing for your input at every step, Claude Science has an option for that. Claude Science is the collection of plugins and interactive viewers that works inside Claude. With this option selected, Claude continues on its own, while automated safety checks take place ahead of most of its actions. The option is called **Auto**, and you pick it from the permission setting in the message box, where the alternative is Manual.